**Q: How do I register a customer in the User Profiles API, and what do I get back?**

Call Create User Profile, an endpoint of the beta User Profiles API on platform.claude.com:

```
POST /v1/user_profiles
```

The call registers one of your platform's end customers as a user profile, and it returns an ID. That ID is the value you send on the requests you make for that customer, which is how each request names who it is for. The other endpoints of the API that act on a single profile, such as get, update and delete, take the profile's ID in the path as `{user_profile_id}`.